**We run several customers' agents in one container with the Claude Agent SDK. Each customer gets a separate `query()` call, so they're already isolated from each other, right?**

No, separate calls do not isolate them. Each session does get its own `claude` CLI subprocess, but by default the Claude Agent SDK (TypeScript and Python) loads settings and `CLAUDE.md` memory files from the filesystem. In a container shared by multiple tenants, meaning separate customers, those files can carry one tenant's context into another tenant's session. Isolation has to be configured: skip the filesystem settings, disable auto memory, and give every tenant its own config directory and working directory, along with its own egress rules at your proxy.